When a user can't sign in to one of Google's remote MCP servers from Claude Desktop on third-party inference, the error text is found on that user's own device. An administrator looks for messages like `invalid_client` or `client_secret is missing`, which identify the cause and the fix. The place to look is the logs directory, in the file named `main.log`.